**Q: What gets an email into "Needs you" in the Small Business plugin's inbox-manager?**

One condition governs it: the owner personally has to do something. The inbox-manager skill in Anthropic's Small Business plugin sorts mail into "Needs you," "Drafted" and "Handled," and its triage rules test a candidate for the first bucket against seven signals:

1. A decision only the owner can make
2. Money moving
3. An unhappy customer
4. A hard deadline
5. A commitment already promised
6. Anything legal or regulatory
7. Payment details changed

Mail that calls for no personal action from the owner does not belong in that bucket.